**Resolving "the third one down on the left"**

A customer who says "the third one down on the left" is pointing at a layout, and the agent needs to know that layout to answer. If the client has rearranged a flat list, the agent's arguments no longer match what the customer sees; ordered rows and carousels that mirror the UI keep them aligned. With that structure in place, the arguments of the most recent UI tool call in the messages array hold the answer. Anthropic's "A guide to the anatomy of effective commerce agents" lists this as a benefit of presentation tools.